**Q: Am I right that the initiating-coverage skill counts shipping as part of cost of revenue?**

That's right. Step 3 (Model Operating Expenses) of Task 2 in the initiating-coverage skill, which belongs to the equity-research plugin in Anthropic's financial-services repository, begins with cost of revenue and has Claude break COGS (cost of goods sold) into four components. Shipping and logistics is one of them. The other three are product costs, which cover materials and manufacturing, service delivery costs, and other direct costs. Research and development, sales and marketing, and general and administrative expenses are handled separately, in their own templates later in the same step.